Leverage should be lowest in the upside case and highest in the downside case, the reverse of the ordering for profit and cash measures. Net income, EBITDA and free cash flow should rank upside above base and base above downside, and so should gross margin, EBITDA margin and net income margin. Claude tests a model for these orderings through the scenario hierarchy check of the 3-statement-model skill, part of the model-builder plugin in anthropics/financial-services.